# Timeline: installing, signing in and starting Claude Code, from 2.1.243 to 2.1.246

**Version 2.1.243**

- The download for native install and auto-update shrank because the binary became zstd-compressed. On Linux x64 it measures about 75 MB instead of 340 MB.
- Native builds began loading code on demand rather than keeping the whole bundle resident, which takes roughly 40–70 MB less memory per session.
- A keyless sign-in appeared under `/login` → Anthropic Console. Labeled "Sign in with your Console account" (recommended), it sits next to the option of creating an API key, and its purpose is to let organizations that don't allow API keys sign in.

**Version 2.1.246**

- The `claude install` and `claude update` commands no longer stop mid-command for a pending managed-settings consent prompt. The prompt waits for the next interactive session.
- Startup gained a warning about Bash allow rules such as `Bash(git * main)`, in which a wildcard precedes the subcommand. Such rules also match options inserted before the subcommand.
- An Auto mode tab joined `/permissions`, where the auto mode classifier rules can be viewed and edited.
- Claude became able to start `/code-review` on its own in more environments: on Bedrock, Vertex AI and Foundry, through the Claude apps gateway, and when telemetry or non-essential traffic is disabled.